**Test matrix: account situations on the Linked billing approval page**

What a person sees while approving an app depends on their Claude account. This matrix serves engineers checking an integration with Linked billing, the beta Claude Platform OAuth feature in which a customer's Claude organization pays for the app's usage.

The full path has four screens, each carrying the app's name and a **Cancel** button: **Select an organization**; **How it works**, which says that the organization pays for this usage at its own rates and ends with **Continue**; **Set a monthly spend limit**; and a last screen for reviewing what the app can do, including the cap, before clicking **Link and authorize**.

| Account situation | Expected result |
| --- | --- |
| One Claude Platform organization | **Select an organization** is skipped |
| One Claude Platform organization plus one with only a Claude subscription | Also skipped, since the subscription-only organization doesn't count |
| Several Claude Platform organizations, only one able to link | The selection screen can appear, and it then also lists those that can't link |
| No Claude Platform organization | **Set up Claude Platform** opens the Claude Console to create one, then returns to the approval |
| Newly created organization without billing set up | Requests billed to it get `user_profile_not_billable` until billing is set up |
| No Admin or Billing role in any organization that's eligible to link | No organization is offered; going back gives the app `access_denied` |
| **Cancel** clicked | No connection; the app receives `access_denied` when the browser comes back |

The last two rows look alike from the app's side, because both end in the same error code. The fifth row differs in timing: the failure shows up on requests billed to the new organization.